Linking the deployment's identity provider to the realm's own issuer URL is part of configuring Keycloak for workload authorization grants signed by self-hosted Claude Managed Agents. An example of such an issuer URL is `https://keycloak.example.com/realms/tickets`. The link is added on the deployment's client, under the **Advanced** tab, and Keycloak names the setting **Custom audience mapping**.